**How did GitLab rate Claude 3 on code generation, and did anyone there say why it performed as it did?**

Taylor McCaslin, Group Manager of Product, Data Science AI/ML at GitLab, gave this assessment in Anthropic's customer story: "We see consistently strong performance from Claude 3 models for thoughtful, holistic, and contextualized code generation and other software development-related tasks." McCaslin attributed the performance partly to Claude's long context window. GitLab chose the Claude 3 models to power its GitLab Duo AI features.